A weather-modeling team works partly on Linux workstations and partly in Linux distributions running on Windows laptops. Their administrator needs to know where the agency's Claude Code configuration goes in each case.

For Claude Code connected to Claude for Government (early access, version 2.1.336 or later), that configuration is the managed settings file, and on Linux it has one system path:

```text
/etc/claude-code/managed-settings.json
```

Placing it there requires root.

The laptops use Windows Subsystem for Linux (WSL). Claude Code inside WSL reads that same path, and it reads it inside each distribution, so a laptop with two distributions needs the file in both. If she would rather manage those laptops from Windows, she adds `"wslInheritsWindowsSettings": true` to the machine-level Windows policy or file, and no file is needed inside the distributions.